`SANDBOX_DOCKER_RUN_ARGS` is the environment variable that the self-hosted sandbox demos in anthropics/claude-quickstarts use to fix a networking problem under rootless Docker, where a container can't reach a service on the host. The runbook sets it when launching `start.sh`:

```sh
SANDBOX_DOCKER_RUN_ARGS="--add-host=host.docker.internal:host-gateway" ./start.sh
```

The container then addresses the host by the name `host.docker.internal`.